Priya maintains an inventory service that her team is porting to a new language with many Claude Code agents working in parallel. Before launching anything, she wants certain commands blocked so that the agents can't run them mid-loop, and she isn't sure where that list belongs.

The Claude Code Migration Kit, in the GitHub repository anthropics/code-migration-kit-with-claude-code, ships the list as a template, `templates/settings.json`. It holds deny rules, which are permission rules that block commands such as mutating git operations, builds and test runs. The file goes in `.claude/settings.json` of the repo being migrated, and the human installs it. The kit says the install is "a copy, not a suggestion":

```
cp templates/settings.json <target repo>/.claude/settings.json
```

Priya replaces `<target repo>` with the path to the inventory service's repository and runs the command herself.